The scheduling software at a community theater exists only as a desktop program with menus and buttons. A volunteer developer wants Claude to move rehearsal slots around in it and first considers running the experiment on her own laptop.

Computer use on Claude Platform fits the goal. It lets Claude interact with a desktop environment through screenshots, mouse and keyboard, so Claude can see the scheduler and ask for clicks and typing. The laptop is the wrong place to run it, because computer use requires a sandboxed computing environment, such as a dedicated virtual machine or a container with minimal privileges. She installs the scheduler in a dedicated virtual machine and has her application carry out Claude's actions there. On a model and platform that offer it, she declares the current form, the computer toolset:

```json
{"type": "computer_toolset_20260801"}
```